An architecture firm keeps project drawings metadata behind a Model Context Protocol (MCP) server on its office network. The IT lead wants Claude to reach it, but stalls on an early question: the firm could build its own app on the API, or designers could simply ask questions in claude.ai. Which setup should be requested?

MCP tunnels, which give Claude a path to a private MCP server, work with two products: Claude Platform and Claude Enterprise. The deciding factor is the product where the server will be used.

If the firm builds an app or agent with the Messages API or Claude Managed Agents, it picks Claude Platform and requests access to the research preview. If designers will work in claude.ai, it picks Claude Enterprise and asks its Anthropic account team for access. The designers prefer claude.ai, so the IT lead contacts the account team.